Download time limits for a Claude connector using the experimental `io.modelcontextprotocol/files` MCP extension apply to each `GET` that the file's storage serves:

- Starting the response: 30 seconds.
- Sending the body: 30 seconds plus 1 second for each 256 KiB, with at least 1.875 MiB delivered in any 30 seconds.
- Total time for one `GET`: 290 seconds.

The download fails when the storage exceeds any of the three.